**Handling a Zoom Team Chat webhook event with Rivet**

Reacting to a webhook event in a Rivet app means registering a handler by event name on the client. The Zoom plugin's starter example, in Anthropic's knowledge-work-plugins repository, listens for `chat_message.sent` and prints the event's `payload` to the console with the label `"event"`. Here `teamchatClient` is an instance of `TeamChatClient` from `@zoom/rivet/teamchat`, and the method that does the registration is `webEventConsumer.event`.

```javascript
teamchatClient.webEventConsumer.event("chat_message.sent", ({ payload }) => {
  console.log("event", payload);
});
```